**How to move a Claude Code workflow from a subscription to Microsoft Foundry**

Microsoft Foundry is an Anthropic-operated provider that Claude Code uses when you set `CLAUDE_CODE_USE_FOUNDRY`.

1. **List what you lose.** Foundry has none of the features that require a Claude subscription. Fast mode, Advisor, Channels, the analytics dashboard, server-managed settings, and the `/design-sync` and `/import` commands are also unavailable.

2. **Replace scheduling.** Cloud scheduled tasks, started with `/schedule`, need a subscription, so use the `/loop` command in their place. The same swap applies on Amazon Bedrock, Claude Platform on AWS, Google Cloud (Anthropic managed), and Google Cloud (Google managed).

3. **Replace cloud sessions.** These are subscription-only too. On Foundry, move that work to GitHub Actions or GitLab CI/CD, as you could on Amazon Bedrock and Google Cloud (Google managed). Claude Platform on AWS is narrower: GitHub Actions is unavailable there, so GitLab CI/CD is the alternative.

4. **Check your version for auto mode.** Auto mode with Opus 4.6 or Sonnet 4.6 requires Claude Code v2.1.328 or later, and with Haiku 5.5 it requires v2.1.293 or later. Amazon Bedrock and Google Cloud (Google managed) share these minimums.

5. **Note the reporting default.** On Foundry, error reporting and telemetry to Anthropic start out off, as they do on Amazon Bedrock, Google Cloud (Google managed), and Claude Platform on AWS. Some traffic still goes to Anthropic, and you can opt out of it.